**Beta error codes about external keys and Google Cloud projects**

Problems with external keys have two codes in the Claude API's Beta reference, `external_key_not_found` and `external_key_provider_mismatch`. Problems with a Google Cloud (GCP) project also have two, `gcp_project_controlled_by_another_organization` and `gcp_project_not_verified`. All four codes come with an error details object of their own. In the same order, these are `BetaExternalKeyNotFoundErrorDetails`, `BetaExternalKeyProviderMismatchErrorDetails`, `BetaGCPProjectControlledByAnotherOrganizationErrorDetails` and `BetaGCPProjectNotVerifiedErrorDetails`.